Threshold compaction (beta) divides its work between the Claude API server and the client. The server does four things: it detects that input tokens hit the trigger threshold, summarizes the conversation, creates a `compaction` block holding the summary, and continues the response with the compacted context. The client has a single step, which is appending that response to its messages before sending the next request.